A Claude API request cannot mark all of its tools with `defer_loading: true`, the flag that holds a definition back until Claude finds it by searching. One or more entries must remain undeferred, and these are what Claude sees at the start. If `get_weather` and `search_files` are both deferred, neither is in the initial context, and the entry left loaded is normally the tool search tool, available on Claude 4.5 and later models.